An `agent.message` preview in Claude Managed Agents is made of two event shapes, sent on a stream that opted into live previews. The announcement names the type and ID of the upcoming message:

```json
{"type": "event_start", "event": {"type": "agent.message", "id": "sevt_01abc..."}}
```

Each continuation refers back to that ID and brings an `index` and a piece of text:

```json
{"type": "event_delta", "event_id": "sevt_01abc...", "delta": {"type": "content_delta", "index": 0, "content": {"type": "text", "text": "Here is the summary"}}}
```